An infrastructure lead is writing the change ticket for routing his Claude Code runner fleet through a single gateway. His draft starts with "generate the key, then deal with the runners later."

That order is wrong for the Claude Code self-hosted Agent Proxy, which is in public beta. The ticket should list four steps in this sequence:

1. Update every runner in the self-hosted environment before issuing the environment's first Agent Proxy key.
2. Set up the proxy on a VM of its own.
3. Point the runners at the proxy, and replace them under the runner egress rule, the rule that limits what a runner can reach outbound.
4. Check that the runners use the proxy.

The runner update comes first, ahead of both the key and the proxy installation.